"What can you access from here?" is the question to ask Claude in Claude Tag to check what applies in your current location. It works in a channel or a DM. The check is useful because the tools Claude can use differ from place to place, so access in one channel may not match access elsewhere.